During a launch review at a trivia app company, someone asks whether Claude can still open a rival's answer site in Slack. The developer points to the rule that forbids the host and considers the matter closed.

That rule is a block entry in a Claude Tag Bundle, created through the Claude Tag API (beta, for Claude Enterprise organizations only). It refuses matching requests that pass through Agent Proxy. In an environment that Anthropic hosts, however, pages opened with Claude's fetch tool and plain HTTP requests aren't covered by domain entries. The environment's network access setting decides those.

Shutting the host out takes two pieces together: the block entry, plus an environment that doesn't allow the host. With the block entry alone, the fetch tool and plain HTTP requests can still reach the site if the environment permits it.